Above 0.5 indicates a daily habit and below 0.2 suggests infrequent usage: these are the thresholds that the metrics-review skill in Anthropic's knowledge-work-plugins repository gives for stickiness, the ratio of daily to monthly active users (DAU/MAU). Alongside the thresholds, the skill ranks the direction of active usage above its absolute size. It also recommends splitting active users by type, since casual users act very differently from power users.